**Q: Last step has me stuck. I've built a Python list called `retries` from the refusals in my Claude batch. How is it submitted, and what about nights when it's empty?**

Pass the list to `client.messages.batches.create` as `requests`, and wrap the call in a check on the list:

```python
if retries:
    batch = client.messages.batches.create(requests=retries)
    print(batch.id)
```

The `if retries:` guard covers the empty nights, since the Anthropic Python SDK call runs only when the first batch had refusals to resend. Each item in `retries` holds a `custom_id` and the `params` for the other model. The call returns the new Claude Message Batch, and its ID is `batch.id`. This second batch is asynchronous like the first, so keep that ID for reading the results after it ends.